**Q: We've got long-running agent sessions on Claude Fable 5 and a few on Claude Mythos 5.1. I'm torn between Claude Opus 5.6 and Claude Fable 5.2 for continuing them. Does it matter for the reasoning already in there?**

It does, and Claude Fable 5.2 is the one that keeps it. Thinking blocks, which carry Claude's earlier reasoning, from Claude Fable 5.1, Mythos 5.1, Fable 5, and Mythos 5 are read by Claude Fable 5.2, Mythos 5.2, Fable 5.1, and Mythos 5.1. They aren't read by Claude Opus 5.6, Opus 5.5, Sonnet 5.6, Sonnet 5.5, or Haiku 5.5. On Claude Opus 5.6, preserved thinking drops those blocks for the request, with no error and no billing for them. Keep sending the whole history either way.